**`the server does not offer the upgrade`: what to change**

`the server does not offer the upgrade` is a mail settings error from a self-hosted Claude Managed Agents server. It shows up in the server log, and the `check-mail` command prints it as well. The remedy is a connection that offers STARTTLS, and you can get one in either of two ways: use a different port, or use a different mail server. After making the change, restart the Managed Agents server.